Out of habit, a developer on a harbor tide-and-fishing app numbers everything she revises. Before uploading the second edition of her report instructions for Claude, she edits the header from `tide-reports` to `tide-reports-v2`.

That edit breaks a rule for custom Agent Skills on the Claude API. A Skill is a folder whose `SKILL.md` file carries `name` and `description` frontmatter, and the `name` in every new version must match the Skill's existing name. She restores `name: tide-reports`.

No hand-numbering is needed, because each version receives an auto-generated ID such as `skver_01AbCdEfGhIjKlMnOpQrStUv`. In Python, after `from anthropic.lib import files_from_dir`:

```python
client = anthropic.Anthropic()

new_version = client.skills.versions.create(
    skill_id="skill_01AbCdEfGhIjKlMnOpQrStUv",
    files=files_from_dir("tide-reports"),
)
print(new_version.id)
```

The upload must contain the full file set, since omitted files are not carried over.